A Claude API response can stop with `stop_reason: "tool_use"` while a requested fetch has not yet happened. This occurs when one group of parallel tool calls mixes a client tool, whose result the application supplies, with web fetch, a server tool that the API runs. Returning the `tool_result` blocks for the client calls is what makes the API carry out the pending web fetch.